**`type`, `actor`, `id`, `created_at`, `organization_id` and `organization_uuid`**

These six fields recur on the Claude Compliance API activity objects for directory sync, discoverability, domains, single sign-on enforcement and routing, and Microsoft Entra tenant linking, all returned by `GET /v1/compliance/activities`. `type` is optional and defaults to the activity's own name, such as `org_domain_verified`. `actor` is required and is an `APIActor`, `UserActor`, `UnauthenticatedUserActor` or one of 9 more actor types. `id` and `created_at` are optional strings. `organization_id` and `organization_uuid` are optional strings that can also be null.